To confirm that an app behaves correctly before Zoom App Marketplace review, a developer checks three things: that OAuth authorization runs through to a successful finish, that errors are handled in a user-friendly way, and that cleanup happens in the deauthorization webhook when a customer uninstalls the app. All three are functional items on the pre-submission checklist in the Marketplace Publishing & ISV Guide, which belongs to the partner-built Zoom plugin in Anthropic's knowledge-work-plugins repository on GitHub.